Text on a webpage or inside an image can act as a command during computer use: in some circumstances it may override what the user asked for or lead Claude into mistakes. The suggested defense is to keep Claude isolated from sensitive data and actions. Anthropic relates these risks to prompt injection and states them in the README of the Computer Use Demo, whose default model is Claude Opus 4.8; the warning is worded for Claude broadly rather than for one version.